**Questions and Answers on Build with WordPress**

*Where is Build with WordPress found, and what is it for?*
It is listed among the plugins in the Claude plugin marketplace on claude.com. The listing summarizes it this way: "Craft production-grade WordPress sites and applications. Everything from themes and plugins to commerce and deployment."

*How does a user get the plugin to start working on a task?*
The user asks Claude to build a WordPress project. The plugin's skills, meaning its capabilities for different kinds of WordPress work, are triggered by that request, and the right ones activate automatically.

*Can the plugin check the quality of a site?*
Yes. Build with WordPress includes a site auditor, a tool that checks three aspects of a site: its accessibility, its design and its performance.

*What happens after the auditor finds a problem?*
According to the listing, the auditor fixes what it finds. It then checks the site again, and the re-checking continues until everything passes.

*Which WordPress tool does the plugin work with for previewing and deploying?*
The listing names WordPress Studio. Build with WordPress works with WordPress Studio for both previews and deployment.